Every pull request to the Anthropic Terraform provider is tested for breaking changes, meaning changes that make the provider reject, replace, or change something it previously did not. A continuous integration job named `breaking-changes` does this testing in the anthropics/terraform-provider-anthropic repository. The check that the job runs is called tfcompat, and its code sits in `tools/tfcompat/`.